**Letting a skill URI travel**

Skill URIs reach a model from several places: a user pastes one, server instructions mention one, or another skill's `SKILL.md` points to one. Display names may have been qualified to resolve collisions, so translating a URI back into a name is best avoided. SEP-2640, the Model Context Protocol (MCP) Skills Extension created 2026-04-23, handles this in its illustrative host design by having `read_skill` accept `server` and `uri` directly. Hosts with an existing name-based loader add those two inputs to it instead of building a second tool, optionally reserving one `server` value for local skills whose `uri` is the `SKILL.md` path.